Legacy ZDR is a form of zero data retention (ZDR) that a Claude Platform company needs if it separates eligible end-customer traffic from other traffic by workspace. Whether an organization has it can be seen in the Claude Console. Open the Data retention page at platform.claude.com/data-controls/retention and look at the setting of a new workspace. In an organization that lacks Legacy ZDR, workspaces have standard data retention.